**Setting `"error"` for Message Batches items**

`"error"` is the value of the preserved-thinking behavior field (the field that also accepts `drop_block`) that makes a request fail when a replayed thinking block does not match its conversation. In the Message Batches API it must be set explicitly if items should fail. While the field is unset, the Message Batches API never fails an item on this check: it drops the failing blocks or, on some models, can let them through, and it sends no diagnosis header. The check applies to Claude models with preserved thinking, such as Claude Fable 5.1.